When a farm cooperative's help desk investigates a blocked Claude request, someone has to find the matching entry in the screening service's own records. The developer has been squeezing a lookup code into the message that staff see.

Inference hooks (Claude Enterprise only) give that code its own field. The cooperative's AI security server, the service that Anthropic calls for allow or deny verdicts, can return `reference_id`, its own identifier for the evaluation. Anthropic records it on the denial's `inference_hooks_request_denied` compliance activity and never shows it to the end user.

```json
{"action": "deny", "reference_id": "eval:7f3a/0042"}
```

The value is a string or null of at most 50 characters, drawn from `[A-Za-z0-9._:/-]`. It must stay opaque, so a name, an email address or a snippet of the prompt doesn't belong in it.